The support runbook for a pharmacy-shelf labeling tool has two separate pages for two `403` refusals. An engineer follows the page matching the code she received, finds no cause that fully fits, and gets stuck.

In Claude Platform OAuth linked billing (beta), the codes `user_profile_billing_not_authorized` and `user_profile_not_billable` overlap. A request that fits causes of both can get either one. For example, a request might use the wrong credential and also name a customer who isn't linked, and you can't count on which code comes back.

Handle the two codes together, in the application and in the runbook. Start with the causes of the code that you received, and if they don't explain the refusal, go through the other code's causes. Automated tests should likewise accept either code for a request with both kinds of fault.